**Choosing a Salesforce search call**

A keyword search in Salesforce does not require a handwritten SOSL statement. The keyword goes in `q`, the objects in a repeatable `sobject`, per-object options in `{Object}.fields`, `{Object}.where` and `{Object}.limit`, the field group in `in` (`ALL`, `NAME`, `EMAIL`, `PHONE` or `SIDEBAR`), and caps in `overallLimit` and `defaultLimit`; that call is `GET /parameterizedSearch`. Raw SOSL goes in `q` on `GET /search`. Typeahead-style suggestions come from `GET /search/suggestions` (params `q`, `sobject`), and the user's pinned or frequently used objects from `GET /search/scopeOrder`. All four appear in the API reference of the `salesforce-api` skill in Anthropic's claude-tag-plugins repository.